`Bedrock streaming response has content-type "text/event-stream"; expected "application/vnd.amazon.eventstream"` is an example of the error Claude Code raises when a stream from Amazon Bedrock arrives with the wrong content-type. It means that a gateway or proxy between Claude Code and Bedrock is transforming the response body or its `Content-Type` header. Bedrock streams use `application/vnd.amazon.eventstream`, so Claude Code rejects a successful streaming response that reports any other type, and it does not retry the request.